On a construction site, project manager Ana rarely has both hands free, so she records short audio messages in Slack instead of typing. When she wanted Claude's help turning one into a task list, an assistant back at the office typed out what she had said first.

Claude in Slack can work from those recordings. In the Claude Code 2.1.300 release (October 14, 2026), Claude Tag added support for Slack voice clips. Claude reads Slack's transcript of a clip, which means the written version that Slack itself produces from the audio.

One condition applies: this works when Slack has a transcript for the clip. If Slack has transcribed Ana's message, Claude can use that text and her assistant no longer has to retype it.